**Console download depends on permissions**

A teammate who looks for a batch's results in the Console may or may not be able to download them there, because that option exists only where the organization's permissions allow it. The Claude Message Batches API also makes the results available through the batch object. Since the output can be large, it should be streamed rather than pulled down all at once. The property on the Message Batch that locates the download is `results_url`.